**`/policy-redraft` with an empty policy library**

`/policy-redraft`, the redrafting skill in the regulatory-legal plugin of Anthropic's claude-for-legal repository, halts in one configuration case. When the policy library is empty and the gap (the shortfall between a policy and a regulation) doesn't name a specific policy, the skill tells Claude to stop and ask: "I need the current policy text to redraft. Paste the text of the affected policy, or point me at the file."